To avoid re-entering an API key for the Claude Platform `ant` CLI in every terminal session, store it in the shell's startup configuration. Bash users write it to `~/.bashrc` and source that file:

```bash
echo 'export ANTHROPIC_API_KEY=sk-ant-api03-...' >> ~/.bashrc
source ~/.bashrc
```

For zsh, the file is `~/.zshrc` instead. Windows users run `setx ANTHROPIC_API_KEY "sk-ant-api03-..."`, then start a fresh terminal so that the new value applies. In all three cases the setting being saved is the `ANTHROPIC_API_KEY` environment variable.